Most exceptions raised in Anthropic PHP SDK middleware, the code registered around HTTP requests, travel to the calling application exactly as thrown. There are two departures from that rule. One triggers a retry of the attempt, and it is `Anthropic\Core\Exceptions\RetryableException`. The other is counted as a connection error, so the application has to catch `APIConnectionException` rather than the original type. That second case applies when the thrown exception is a PSR-18 `ClientExceptionInterface`.